**Selecting a branch, tag, or commit for a marketplace plugin**

A Claude Code plugin fetched with a `github`, `url`, or `git-subdir` source can be tied to a chosen point in its repository. To name a branch or tag, set `ref`, which otherwise falls back to the default branch. To pin an exact commit, set `sha` to the complete commit hash, 40 characters in lowercase. If both fields appear, the commit in `sha` is the one checked out.

```json
"source": {
  "source": "github",
  "repo": "your-org/formatter",
  "ref": "main",
  "sha": "0123456789abcdef0123456789abcdef01234567"
}
```